**`Pathname` and `FilePart` for uploads in the Ruby SDK**

`Pathname` became an accepted input for file uploads in version 0.1.0-beta.2 (2025-04-09) of the Anthropic Ruby SDK, alongside raw IO handles rather than replacing them. `FilePart` is the class used to specify a content type, a capability added in version 0.1.0-beta.7 (2025-05-15).